In one week, Priya, an operations lead at a furniture shop, receives three recommendations for extending Claude: a name to look up, a link to a Git repository, and a zip file. All three are plugins, which are packages of skills, MCP connectors, commands and agents. The plugins page at claude.ai/customize/plugins has a route for each.

For the name, she finds it among the listed plugins, selects it to read what it contains, then selects **Add**. For the repository link, she uses **Add > Add marketplace**, because a marketplace is a Git repository that contains plugins. For the file, she uses **Add > Upload plugin**.

Anthropic's directory checks don't cover plugins from a marketplace URL or an upload, so she uses those two routes only for sources she trusts. On Team and Enterprise plans, an Owner decides whether members can add their own.